To learn how many tokens a given MCP tool or memory file accounts for in a Claude Code session, read the per-item lists in the `/context` data. Tools are identified by wire `name` (for example `mcp__linear__create_issue`) and `server_name`. Loaded memory files are identified by `path`, with `type` carrying a source label like `User` or `Project`. Both kinds of entry have a `tokens` count. In the TypeScript Agent SDK (v0.3.232 and later), these lists are the `mcp_tools` and `memory_files` fields of `SDKContextUsage`.

```typescript
// usage is an SDKContextUsage
for (const t of usage.mcp_tools) console.log(t.server_name, t.name, t.tokens);
for (const f of usage.memory_files) console.log(f.type, f.path, f.tokens);
```